At a recruiting software vendor, a product manager is shipping recorded candidate interviews with automated scoring, plus an add-on that checks applicants' histories. He asks the legal team which hiring-related laws the review will bring up.

The launch-review skill in Anthropic's product-legal plugin (claude-for-legal repository) has an employment / HR tech overlay. When a launch involves that sector, the skill tells Claude to surface these regimes before calibrating severity:

- Title VII
- EEOC guidance on AI in hiring
- the ADA
- state AI-hiring laws: IL AIVIA, NYC Local Law 144, and CA / CO / UT / NJ analogs under consideration or enacted
- state biometric laws (IL BIPA, TX / WA analogs) for video-interview and keystroke products
- FCRA for background or verification products

The last two entries are tied to product types that match his launch: biometric laws to the video interviews, and FCRA to the background add-on.